Before every turn, a screenplay feedback tool checks the request's size against a writer's monthly allowance. It also queues whole-script reviews for bulk processing. The developer recently adopted message threads for live chats and wants to reuse the same small request bodies in both places.

Message threads are a Claude Messages API beta (header `message-threads-2026-08-12` on every request) in which the `thread` field lets the server hold the conversation, so later requests contain only new messages. They support neither token counting nor Message Batches.

For the allowance check, count the full conversation together with `system` and `tools`, taken from the tool's own copy of the history, rather than the short continue request. That copy is needed anyway to replay an expired thread. The bulk reviews go through Message Batches as full requests without `thread`.